A codebase might include `@aws-sdk/*` packages, define infrastructure as code in Terraform, CDK or SAM, build serverless functions on Lambda, or rely on S3 and DynamoDB for cloud data. The Claude Code Setup plugin's claude-automation-recommender skill reads each of these as a cue that AWS infrastructure management matters to the project, and the Model Context Protocol (MCP) server it recommends in response is AWS MCP.